Because the Anthropic PHP SDK sends its Claude API requests through whichever PSR-18 HTTP client it discovers in the project, the choice of client is made at install time. Picking Guzzle means that streaming needs no extra setup, which is the reason for the recommendation. Both pieces, `guzzlehttp/guzzle` at `^7` and `anthropic-ai/sdk`, come in with a single Composer command:

```bash
composer require "anthropic-ai/sdk" "guzzlehttp/guzzle:^7"
```